The head of a support team notices that her agents spend most of their shifts on routine questions, and she wants an example of a company that lets software take the first pass while keeping people available. Zapia, the AI assistant that the startup BrainLogic built for Latin American consumers on messaging apps like WhatsApp, is set up that way. According to Anthropic's case study, Claude enables Zapia to handle various customer service inquiries itself. Escalation, meaning handing the conversation to a human agent, happens only when necessary. Customer support is one of several uses of Claude in Zapia, alongside product recommendations, purchase assistance and local business search.